Marisol gave her spreadsheet agent a set of skills, then ran it through the Modal demo from anthropics/claude-quickstarts. The session kept going, but the runner's output included the line `failed to download skill`, and she wondered whether she had misconfigured something.

This is the demo's expected default behavior. The skills API accepts only the environment key, the credential for the whole self-hosted environment. The demo deliberately keeps that key in its webhook function and out of the Modal Sandbox, because the agent runs arbitrary bash and could read anything the Sandbox holds. The Sandbox has only a per-session token, so skills are not downloaded. `sandbox_runner.py` logs `failed to download skill` and carries on with the session.